**A regular team member, neither owner nor admin, edited the Bundle that belongs to their channel while Claude Tag read-only mode was on. Bug?**

That is expected behavior. A channel's own Bundle gets looser treatment than ordinary Bundles under read-only mode in the Claude Tag API (beta, Claude Enterprise organizations only). Besides organization owners and Claude Tag admins, people who can edit the channel are allowed to change what that Bundle holds, such as its instructions or repositories.

Its attachments stay open as well. People can attach, detach, and delete a channel's own Bundle wherever it is attached. Any of these changes can alter what Claude can use in a channel.